`description` is the part of a Claude API tool definition that explains the tool in prose. Claude leans on it heavily for two separate judgments: when the tool should be used, and how to use it. For that reason it should be detailed, and it should state the conditions for calling the tool as well as what the tool does.

```json
{
  "name": "search_database",
  "description": "Search the product database by keyword. Call this when the user asks whether an item is sold. Pass one product term per search.",
  "input_schema": {
    "type": "object",
    "properties": {
      "query": {"type": "string", "description": "Product term, e.g., desk lamp"}
    },
    "required": ["query"]
  }
}
```